**Q: I thought the safety classifier only mattered once I actually switched to Auto mode. I'm in Plan mode in Claude Desktop on 3P, and Claude used one of our MCP tools without asking me. Is that expected?**

It can be. While Auto mode is available, its safety classifier, which reviews Claude's actions and blocks risky ones, also decides shell commands in Plan mode.

In Claude Desktop 20.12914.0 or later, its reach in Plan mode is wider for Code sessions. There it also decides calls to tools of your MCP servers and built-in connectors that the server marks as read-only. When the classifier allows such a call, Claude uses the tool without asking the user. The exception is a tool that your configuration sets to `ask`.